Updating the advisor is step four of the review that follows a switch from Claude Fable 5.1 to Claude Fable 5.2. It applies to applications that use the advisor tool, in which one model (the executor) gets advice from another (the advisor). Once the executor runs on Claude Fable 5.2, the advisor's `model` must be set to `claude-fable-5-2` or `claude-mythos-5-2`, so the advisor configuration needs another look during the upgrade.